**Experiment notebook: planning an effort sweep for a Claude data-cleaning agent**

*Entry 1.* The agent loops over tool calls on the Claude API, and users wait for the whole job. First candidate lever: effort, the setting that controls how many tokens Claude spends.

*Entry 2.* Wrote down what to expect. At a lower level, the model spends fewer tokens and loses some capability, so individual calls should be shorter. Tokens per second should stay about the same, so a flat output-speed chart would not mean the change failed. Because this is a loop, the number of calls will probably shift with the level too. Added a column for calls per task.

*Entry 3.* Drafted the list of levels, then cut it. Acceptance depends on the model and on the `thinking` setting our code sends, so only levels valid for that combination stay. Noticed that production requests omit effort and rely on the default. Defaults differ between models, so the baseline run will state its level explicitly, and production should do the same.

*Entry 4.* My draft only went downward from the default. Added the accepted levels above it, since they belong in the sweep as well. Those cost money: what a higher level adds per task counts against our cost limit. Added a cost column.

*Entry 5.* Fixed the schedule. The first plan ran every eval task at one level, then every task at the next. Seconds depend on traffic load, time of day and the network, so that order could credit a level for a quiet hour. The new plan interleaves the levels in time, alternating among them throughout the session.